**Steering Claude Opus 5 delegation when you write your own prompt**

To guide how Claude Opus 5 delegates to subagents in a Claude Agent SDK query that doesn't use the `claude_code` preset, add the Opus 5 prompting guide's delegation instruction to your prompt yourself. That instruction fits into any prompt. The step is needed because Claude Code's own line, which tells Claude to call the Agent tool only when asked, exists only in the system prompt that Claude Code builds. No such prompt is built in two cases: a custom system prompt, and a query with no `systemPrompt` at all.